**Q: I'm new to this plugin. Most Opus Growth tool names seem to end in create, edit or read. Are there any that don't fit that pattern?**

Yes, five of the listed tools fall outside it. Alongside per-platform tools such as `google_ads_create`, `google_ads_edit` and `google_ads_read`, the Claude marketplace listing for the Opus Growth plugin includes `account_snapshot`, `fetch`, `ga4_link_google_ads`, `get_connection_status` and `get_report`. Two of those names begin with `get_`, and one carries the names of two products, GA4 (Google Analytics 4) and Google Ads. The remaining two, `account_snapshot` and `fetch`, have no platform in their names at all.